**Q: Do the tests for owner-liveness-sweep call GitHub for real? I'd like to know whether they need network access, and where they run in CI.**

They make no network calls. The test suite for the `owner-liveness-sweep` action in anthropics/claude-plugins-community is `test-sweep.sh`, and it is hermetic. It uses a PATH-shimmed `gh`, meaning a stand-in placed on the PATH answers in place of the real command, together with fixture GraphQL responses instead of live ones. In CI, `test-sweep.sh` is wired into validate-plugins.yml, where it sits alongside the test suites of the bump action, `bump-plugin-shas`.